A script that enables a Claude Code plugin may get exit code `1` simply because nothing needed to change. In that case `claude plugin enable` reports `Plugin "formatter" is already enabled` for the resolved scope. The script can recognize the situation and count it as success by running the command with `--json` and checking for `"alreadyInGoalState": true` or `"failureCode": "already_in_goal_state"`. Disabling has a matching no-change outcome: `claude plugin disable` on a plugin that is already off gives `Plugin "formatter" is already disabled` with exit code `1`.